**Q: We're moving our Claude-powered app off an older model and I mostly want a smaller bill. Is there a systematic way to do this?**

Yes, provided you have an eval, meaning a scored test set that measures your app's output quality. The method is an eval-driven cost-reduction search: you change one of the app's cost levers, such as the Claude model or the effort setting, and look for a configuration that costs less while scoring equal or better. A migration like yours, from an older model and prompt to a current one, is the typical occasion for it. The eval is a precondition, since it is what you measure quality against. If you don't have one, this search doesn't apply, and you should follow the no-eval cost checklist, which begins with caching and leaves the model change for last.